A platform holding a version of an eligibility list may want to know whether it is still the newest. The check is a comparison of `id` values: the platform asks for a single result, which is the latest version because results come newest first, and sees whether its `id` matches the one held. Anthropic must have approved the platform. The request sends `limit=1` to this path:

```
GET /v1/user_profiles/eligibility_lists
```

That is the List Eligibility Lists endpoint in the Claude API's beta User Profiles API.